**Could someone show me a working curl command for fetching a plugin version's zip from Anthropic's Plugins API? I just want something to paste into a terminal.**

This calls the Download Plugin Version Archive endpoint:

```bash
curl https://api.anthropic.com/v1/organizations/plugins/$PLUGIN_ID/versions/$VERSION/content \
    -H 'anthropic-version: 2026-10-21' \
    -H "Authorization: Bearer $ANTHROPIC_API_KEY"
```

Set `PLUGIN_ID` to the `plugin_`-prefixed ID and `VERSION` to the `pluginver_`-prefixed ID (`latest` is not accepted). `ANTHROPIC_API_KEY` must be an Admin API key with `read:plugins` or `read:org_audit`, or a Compliance Access Key with `read:compliance_org_data` while the Compliance API is enabled. The response body is the `.zip` itself. The Plugins API serves Claude Enterprise organizations only, excluding those with HIPAA readiness enabled.